Dmitri writes dialogue for a two-person studio making an RPG Maker MZ adventure. While testing a scene, he finds that the cellar door stays shut after the innkeeper hands over the key. He wonders whether a helper for Claude is built for an ordinary question such as "why won't this door open?"

The `rpg-maker-project` skill in oasis-b's Living World Kit Lite for RPG Maker plugin is meant for this kind of moment. Its description lists cases for its use: the user works on an RPG Maker MV or MZ game, asks how something in the project works, asks why an event, door, quest or switch does not do what they expect, or wants bugs found. Dmitri's stuck door matches the third case directly. A later request to look for bugs, or a question about how the innkeeper's event works, falls under the same skill.